While logging a dispute, a junior lawyer at a bank notices that one of the bank's directors once had ties to the other side. She hopes the software will tell her whether that is a problem.

The `/matter-intake` skill in the litigation-legal plugin (Anthropic's claude-for-legal repository) states that its conflicts step does not decide whether a conflict exists. That judgment belongs to the user or the firm. The step is there to make sure the check happened and that the record reflects it.

She takes the question through the clearance method that her practice profile, the plugin's `CLAUDE.md` file, declares, and then records the outcome. If the tie is flagged but cleared, it goes in the notes, as in the skill's own example: "Smith on our board sat on counterparty's board 2019–2021 — cleared as non-overlapping to this matter".